**Worked example: oversight for long-running Claude Managed Agents sessions**

A team runs multiagent sessions with async tools on Claude Managed Agents (beta). The sessions are long, and the team wants to catch both waiting tool calls and overreach by the agent.

*During a session.* With async tools, or with workflow runs open, a tool call can wait for an answer while the session still reports `running`. The team therefore answers each call when its event comes in. Because of the async tools, its scheduled sweep covers `running` sessions as well as idle ones.

*When checking permissions.* To find calls that the server denied or paused, the team's Go service reads `EvaluatedPermission` on `agent.tool_use`, `agent.mcp_tool_use`, and `agent.custom_tool_use` events. The field is `evaluated_permission` in its base form, C# shares the Go spelling, and Java and PHP use `evaluatedPermission`. Since the sessions are multiagent, the service also lists each thread's events.

*After events are written.* No one on the team can read so many events, so they add an offline reviewer: an optional job, separate from the sessions, in which Claude reads the events and flags behavior beyond what the agent was granted. They start from the Claude Cookbook's security review recipe, which supplies the prompt, setup steps, and working code.

*When finished.* Transcripts persist until deleted, as sessions are stateful resources, so the team deletes sessions it no longer needs. The product is not currently eligible for HIPAA Business Associate Agreement coverage, or for Zero Data Retention (ZDR) apart from self-hosted Managed Agents under Legacy ZDR.